Signing a Business Associate Agreement (BAA) with Anthropic does not bring every Claude product under it. A developer who sends protected health information (PHI) through eligible Claude API features from a HIPAA-enabled organization is working inside the arrangement called HIPAA readiness. The same developer working in Claude Code is outside it, because Claude Code is not covered. A consumer subscription is outside it too, whichever tier it is: Free, Pro, Max, or Ultra.